An `injection_location` update on a Claude Managed Agents (beta) `environment_variable` vault credential changes only the fields it contains. The object's two booleans decide whether the secret goes into request headers and request bodies. Sending the value below turns body substitution off, while `header` keeps whatever value it already had. This differs from creation, where a field missing from a supplied object defaults to `false`. An update that would leave both locations disabled is refused with a 400 error.

```json
{"injection_location": {"body": false}}
```